Ingrid, a researcher who does nearly everything from the keyboard, renamed her notes folder. When Claude Desktop asked whether to keep it connected to her cloud session, she pressed Return, saw no reaction, and left for lunch. On her return the dialog was gone and Claude didn't have the folder.

This prompt, which Claude Desktop shows on macOS 14 or later for a renamed or moved folder, is answered by clicking a button. Return does nothing. Escape counts as **Not now**, so it leaves the session without the folder until she connects it again.

The prompt also has a time limit. With no answer within 10 minutes, it closes and the session stays without the folder, which is what happened over lunch. Next time she should click **Keep connected** after checking both locations. For now, she can connect the folder from its new location.